A JSON body from the Claude API with `"type": "tunnel_certificate"` describes a CA certificate attached to a tunnel. Besides `type`, it carries `id`, `tunnel_id`, `fingerprint` and three timestamps named `created_at`, `expires_at` and `archived_at`, written like this:

```json
"expires_at": "2019-12-27T18:11:19.117Z"
```

This is the shape of the 200 response from Get Tunnel Certificate, `GET /v1/tunnels/{tunnel_id}/certificates/{certificate_id}`. The endpoint sits in the Tunnels API, a research preview that needs the `anthropic-beta: mcp-tunnels-2026-06-22` header and can change with no deprecation period.